# How cma-dispatcher turns a work item into a running sandbox

`cma-dispatcher`, part of the anthropics/anthropic-cli repository, polls a CMA environment's work queue and gives each session its own sandbox pod through Kubernetes Agent Sandbox. The object it keeps per session is the session handle: a SandboxClaim on the claim path (`-claim-mode` set to `sandbox_claim`), or the Sandbox itself on the direct path (`direct`).

The handle's name comes from the session id. The id is lowercased, every run of non-alphanumeric characters becomes `-`, and the result is cut short enough that twelve hex digits of `sha256(session id)` still fit a 63-character label. The handle carries two labels, `anthropic.com/session-id` and `app.kubernetes.io/managed-by: cma-dispatcher`, and has no lifetime that would delete the session's volume. A handle that already exists is reused only if it bears both labels for this session, and a suspended Sandbox is set back to running. Anyone able to create claims in the namespace can also label them, so the labels deserve no more trust than those writers do.

Next the dispatcher waits for the pod to be Running and, on the claim path, for the claim's Sandbox to be Ready. A pod qualifies when it is named by the Sandbox's `agents.x-k8s.io/pod-name` annotation or after the Sandbox, is controlled by the Sandbox, was created no earlier than the Sandbox's last resume, and is not terminating. The work item is then recorded under that pod's UID.

The pod's `fetch` container collects the item with `GET /work-item`. Only after that call succeeds does the dispatcher ack the item, and it stamps `anthropic.com/last-active` on the claim. No more than `-max-concurrent-handoffs` sessions are provisioned at once, and polling pauses while that many are in flight.